"What could go wrong once strangers can type into it?" asks the owner of a telescope shop, whose developer has only tried the Claude support chatbot on friendly questions about eyepieces.

Anthropic's customer support agent guide names three kinds of risk to prevent when deploying a chatbot, especially for customer service: misuse, out-of-scope queries and inappropriate responses. For this shop, the developer can test one of each: someone abusing the chat on purpose, someone asking for help with a tax form, and a reply unfit to show a customer.

The guide, whose example app runs on `claude-opus-5-6`, describes Claude as inherently resilient to such scenarios. Its guardrails, such as jailbreak mitigation, cross-checking against company policy and output consistency, are additional steps that strengthen the chatbot on top of that resilience.